Sofia edits a trade magazine and wants her mail starred and labeled in the background, with an interruption only for messages that matter and a reason attached. The `smart_classifier` example listener in the email-agent demo of Anthropic's claude-agent-sdk-demos repository works this way. This TypeScript script runs on each incoming email and stores Claude's structured answer in `classification`. For emails that aren't spam, it calls `context.starEmail` when `suggestedAction` is `"star"`. If `suggestedLabels` is present, it applies every entry with `context.addLabel`. A notification goes out only when the classified priority is `"high"`, and it is a high-priority `context.notify` message made of the uppercased category, the subject and Claude's reasoning.

```typescript
if (classification.suggestedAction === "star") {
  await context.starEmail(email.messageId);
}

if (classification.suggestedLabels) {
  for (const label of classification.suggestedLabels) {
    await context.addLabel(email.messageId, label);
  }
}

if (classification.priority === "high") {
  await context.notify(
    `${classification.category.toUpperCase()}: ${email.subject}\n${classification.reasoning}`,
    { priority: "high" }
  );
}
```